**Q: What does the knockout output from `/ip-legal:clearance` look like?**

The knockout check is the step in this trademark skill, from Anthropic's claude-for-legal repository, that tests a mark against intrinsic bars such as generic, descriptive, surname and functional. For every category, the skill tells Claude to write one of two things: the words "no issue identified," or a specific flag with a one-line reason. It adds two prohibitions. The first is "Don't produce a blank table of passes." The second is "Do not rationalize away a clear issue," so a plain problem is to be assessed plainly and flagged. A category marked "no issue identified" does not make the mark clear, since the skill never reaches that conclusion.